**Managing Claude resources as code from CI**

A CI pipeline that deploys Claude agents, skills, environments, memory stores, or deployments from repository files needs each run to update what already exists, not produce duplicates. A lockfile solves this: `claude-lock.json`, checked into the repository, points subsequent local and CI runs at the same resources. The workflow around it is to write one description file per resource, run the command, and approve the printed plan. The command that writes the lockfile is `ant apply`, which the `ant` CLI gained in version 1.30.0, released September 3, 2026.